**Diagnosing a list of unmet Claude Code plugin dependencies**

When Claude Code names several plugin dependencies as unmet, the specific cause of each comes from `claude plugin list`, which you run in your shell. Every error it prints has its own fix: a disabled dependency gets enabled, for example, and one outside the declared version range gets updated. The message that sends you to this command is `... still unresolved: <names>`.